**Q: We never got around to loading our quote template into Claude for Manufacturing. What will the quote look like?**

The quote-build skill treats a quote as a controlled document and normally uses the plant's own template, captured during the plugin's `onboarding` skill. When that template is unavailable, it switches to a neutral quote structure covering every required section. On a customer-facing quote those include line items, prices, quantity breaks, lead time, validity period, terms, and the assumptions and exclusions list. The skill also flags that the controlled template was unavailable, so the estimator knows before releasing the quote that it is not in the plant's format.